Go programs that talk to a Model Context Protocol (MCP) server directly, for instance a local one, can have its tools, prompt messages and resources converted to Claude API types without hand-written code. The client-side MCP helpers that do this are built on top of the MCP Go SDK and live inside Anthropic's Go SDK, in the subpackage called `mcp`:

```bash
go get github.com/anthropics/anthropic-sdk-go/v2/mcp
```